**Public benchmark scores should be enough to choose between Opus and Fable, shouldn't they?**

Not when the test is saturated. Anthropic describes benchmarks as sets of pre-determined tasks or scenarios with known solutions, often for a specific domain. They can be helpful directional guides across model classes and providers. Powerful models such as Opus and Fable, however, can solve almost all the questions on a test, which is called saturation.

In those cases, Anthropic's July 24, 2026 model selection article recommended using the models on real workloads or testing them with your own evaluations. Such an evaluation is typically a curated set of problems drawn from production, including difficult tasks where your current tools fall short, with success criteria that your team defines.